**Am I right that Claude only hooks into Salesforce, and HubSpot shops are out of luck?**

No, both CRMs are supported. Anthropic's Claude for sales page says Claude connects to Salesforce through Salesforce's connector and to HubSpot through the HubSpot connector. The page also lists other revenue-stack tools that Claude connects to, such as Gong, Fireflies, Clay, ZoomInfo, Apollo, Outreach and Docusign, along with your email and calendar. Anthropic's stated purpose for these connections is that sales users don't have to copy and paste, switch between tabs, or explain the context again.